**Trying Agent Skills from a bare terminal**

Someone who would rather not add a language library to a project can still have Claude create a presentation with Agent Skills through the Claude API. They sign up for or sign in to a Claude Console account at platform.claude.com, and they should already know the basics of making API requests. In place of a client SDK, they use two command-line programs: `curl` and `jq`.